# Pull request feedback: "Reduce Claude API spend" bundles three changes

The branch under review switches to a cheaper model tier, turns on prompt caching and lowers the effort setting in one commit. Its description reports lower cost per task and a lower pass rate on the eval.

**1. Split the commit.** With three levers in one diff, nobody can tell which one lost the correct answers, and none can be backed out alone. Each lever should be its own diff, followed by a re-run of the eval for the traffic class it affects. Read pass rate and cost per task together. Only the first lever is compared with the original baseline; each later lever is compared with the last configuration that was kept.

**2. Reorder the work.** The description says the model swap is the centerpiece because it ranked highest for savings. That ranking settles which levers get tried and where eval budget is spent, and it has no say over sequence. Free wins, the changes that cut spend without cutting quality, land first, and here that means caching. Effort and budgets come second. Model choice is last.

**3. Measure caching warm.** Once caching is isolated, send the sample requests sequentially and start counting at the second one. On a cold cache the 1.25x cache writes dominate the total, and a real saving shows up as a regression.

**4. Do not merge an accuracy loss as a saving.** If repeated trials show that the effort change or the model swap costs correct answers, that lever is not an optimization, however much it saves. Revert it and write down the reason.

Requested changes: three separate diffs, in the order caching, effort, model.